A trainee at a commercial firm has forty loose questions for a warehouse director and no idea what order to put them in. Step 3 of the deposition-prep workflow, part of Anthropic's claude-for-legal litigation-legal plugin, has Claude build topics, each being something counsel wants to establish or explore, and organize them around the case theory. There are five groups: background, good facts, bad facts, impeachment, and the pivot fact on which the case turns. Background always comes first. It covers the witness's role, tenure and responsibilities, the reporting structure, and how the witness interacted with the key players. The skill's reason for opening there is to lock in uncontroversial facts before the witness becomes defensive, so the trainee's questions about job title and reporting lines would lead.